**One plugin lives here, the other has its own repository**

Amara runs engineering enablement at a startup. One plugin is stored right beside her team's catalog file, and another is maintained by the payments group as a standalone GitHub repository. She'd been copying the second one over by hand.

In a Claude Code plugin marketplace, each entry in `marketplace.json` has a `source` that tells Claude Code where to fetch that one plugin, chosen by where its files are stored. A relative path fits files inside the marketplace directory itself. A `github` source fits a plugin that is a GitHub repository of its own:

```json
"plugins": [
  { "name": "my-first-plugin", "source": "./plugins/my-first-plugin" },
  {
    "name": "payments-helper",
    "source": { "source": "github", "repo": "your-org/payments-helper" }
  }
]
```

Claude Code first fetches a `github` source at install, so a wrong `repo` appears then.